Rafael spent the autumn planning a cycling trip across Portugal in several long conversations with Claude Haiku 4.5 on his Pro plan. After reading that the model was no longer offered, he feared the routes and packing lists had disappeared along with it.

His conversations are still there. When Anthropic removed Claude Haiku 4.5 from the model selector, the menu for choosing a model, on October 29, 2026, existing Haiku 4.5 chats remained in users' accounts and no chat was deleted. The removal applied to chat, Claude Cowork, and Claude Design on the Free, Pro, and Max plans. Rafael can open his trip chats as usual. If he continues one of them, Claude Haiku 5.5 writes the replies, and he can change to another model whenever he likes. He can also export his Claude data at any time to keep a copy.